"Claude Code: Advanced," Anthropic's workshop for daily Claude Code users, concentrates on two subjects. The first is engineering the context Claude works with. The second is agent orchestration, which the workshop breaks down into subagents, parallel sessions, and agents that finish long-running work while the user is occupied elsewhere, such as in a meeting. Anthropic says these are the two things that separate casual users from power users.